**Claude Managed Agents for customer-facing chat**

Claude Managed Agents provides hosting, sessions and a UI out of the box. For that reason the Claude Cookbook's hosting guide (May 22, 2026) tells anyone building a customer-facing chat product to look at Managed Agents first, before turning to the Claude Agent SDK. A team that takes this route can skip most of the guide's self-hosting work, which covers deploying a Python Agent SDK agent on Docker, Modal or Kubernetes.